**Finance asked me to cap spend per session. We host Claude Managed Agents ourselves and the agent uses our own model ID. Can a budget handle that, and can it include the time a session spends running?**

Yes to both, but only after you set your own prices on the server. A self-hosted Claude Managed Agents server measures session budgets against the prices that it holds. Out of the box, those are Anthropic's list prices as of the release you installed.

Custom prices are required in two cases, and you have both: counting running time toward a budget, and using a budget with your own model ID. When you choose the cap itself, remember that a budget's amount is in cents, so "500" means $5.